**Is `list_themes` the only list-type tool in Beautiful.ai MCP?**

It's one of five. Beautiful.ai MCP, the Beautiful.ai connector that builds and edits presentations in the chat, publishes these listing tools on its Claude marketplace page: `list_icons`, `list_shared_knowledge_notes`, `list_shared_themes`, `list_slide_templates` and `list_themes`. Themes appear twice, because `list_themes` and `list_shared_themes` are separate tools. The other three are named for icons, slide templates and shared knowledge notes. On that last one, the listing says the connector's shared knowledge base is written only by Beautiful.ai staff admins.